Gray italic text marks a caption as still in progress in the Zoom plugin's React `LiveTranscription` sample for the Zoom Video SDK for Web. Each line starts with the speaker's display name in bold and continues with the transcribed words. The `#888` color and italic style come from the component's `<style jsx>` block and apply to entries whose `isFinal` is false. Those entries get the class `interim`, and finished ones get `final`.

```css
.transcription-entry.interim {
  color: #888;
  font-style: italic;
}
.speaker {
  font-weight: bold;
  margin-right: 5px;
}
```